A physiotherapist, Hana, wants to build an exercise-reminder app for her clinic. She knows what bothers her patients but has no opinion on programming languages. Her business partner, who codes a little, does have preferences.

The Aqua plugin in the Claude marketplace handles this in `aqua-discover`, stage 1 of AQUA (AI-powered Quality & Unified Application Engineering). This stage defines the project. It first captures three things: the goal, the problem being solved and the users. Hana can supply all three from her daily work. It then settles the technology direction in one of two ways: it takes the user's stack preferences, or it researches options. If her partner names the stack he wants, those preferences are taken, and if neither of them has a view, the stage does the research.